**srt reported one of my excluded directories as `selfClosed`. I take that to mean every file in there has been verified as unreadable to the sandbox. Is that so?**

That reads too much into it. In the Windows (alpha) profile read grant of Anthropic Sandbox Runtime (srt), `selfClosed` marks an exclusion whose deny could not be written but whose own access list gives the sandbox account no read. That holds for the object itself and, for a directory, for what it hands down to objects created or already inheriting beneath it. It is closed without the deny. The finding does not extend to every object already inside: one of them may carry its own allow, and srt does not walk an excluded store.